**Q: A teammate's MCP connector worked until recently, and now the compliance feed shows "identity_assertion_refused". What does that mean?**

It means no identity assertion could be issued for this user and this server. You are seeing it as the `error_type` of a `mcp_server_managed_auth_token_exchanged` activity in Anthropic's Compliance API, which covers enterprise managed authorization (auto-connect). The refusal happens before a token exchange is attempted.

Two example causes: the user's membership in the organization could not be confirmed, or the MCP server's authorization server is not the one an administrator confirmed. The value is reported when access the user already had could not be renewed, which fits your teammate's case. Depending on the reason, it is also reported when a user first connects. Read `error_subtype` on the same activity, because it names the reason.